**Is answering a pending call safe while the geography is off?**

*I know messages fail when the workspace stops allowing a session's inference geography. But answering a tool call isn't a message, so that should go through, right? Claude Managed Agents, async tools on.*

Don't count on it. While the workspace disallows the session's inference geography, the API rejects a `user.message` event with a 400, and an answer to a call might get that error as well. The action that stays available is the interrupt: you can still interrupt the agent during this time. To clear the error in a Managed Agents (beta) session with async tools, allow the geography again in the workspace.